A chess club's tournament assistant must answer from the official rulebook exactly as written, even late in a long session. Its developer considers a script that compares checksums and recopies the rulebook whenever it drifts.

Removing the ways to alter the file is more direct. The rulebook sits in a memory store attached with `read_only` access, on Claude Managed Agents (beta) with a self-hosted sandbox. That access level stops uploads and makes the worker's `write` and `edit` tools refuse to write under the store's directory, but it leaves the local copy open to other routes.

Closing them takes two steps. First, disable the `bash` tool for that agent. Second, give the agent no custom tools or MCP servers that write to the sandbox's filesystem, since those served from the sandbox run with the worker's permissions.